The Prior Authorization Review Skill is distributed as part of Anthropic's Claude for Healthcare plugin, which is installed with two commands run in order:

```
/plugin marketplace add anthropics/healthcare
/plugin install healthcare@healthcare
```

The plugin's README marks everything in it as experimental and provided as-is for evaluation against test/sandbox systems. It is not validated for clinical use and is not a medical device. It should not drive patient-care or coverage decisions without qualified human review, a limit that covers the prior authorization skill along with the rest of the bundle.